On her first attempt at joint RNA and chromatin analysis, a neuroscientist ran out of memory. After shrinking the data, she got clusters that looked poor. The troubleshooting table in the scvi-tools skill's MultiVI reference, part of the bio-research plugin, gives a cause and a fix for each. A memory error comes from a large ATAC matrix, and the solution is to reduce the peak count and use sparse matrices. Poor clustering comes from too few features, and the solution is to increase `n_top_genes` or the number of top peaks. In the reference's `analyze_multiome` function, these numbers are set by `n_top_genes` (highly variable genes, default 4,000) and `n_top_peaks` (ATAC peaks, default 50,000), so the peak count is lowered for the first problem and raised for the second.